A developer building a customer-support agent for a bike shop tests client scripts in a terminal where Anthropic connection variables are exported. The same terminal is about to restart the Docker Compose stack for self-hosted Claude Managed Agents after a rollback.

Reusing that shell unchanged is a problem. Compose passes the values of `ANTHROPIC_BASE_URL`, `ANTHROPIC_API_KEY` and `ANTHROPIC_AUTH_TOKEN` to your server, and the server uses them for model calls. Values meant for the test scripts would end up governing the server's requests to the model.

Clear all three in the terminal before running Compose commands:

```bash
unset ANTHROPIC_BASE_URL ANTHROPIC_API_KEY ANTHROPIC_AUTH_TOKEN
```

This setup step comes before redeploying the old release. It comes again later, before running `docker compose up --build -d` to restore the limit for idle cleanup, the feature that deletes idle sessions' `/workspace` files.